**Four mistaken beliefs about the Claude SDK tool runner, corrected**

The tool runner is the beta SDK helper that loops over Messages API requests and runs the tools that Claude calls.

**"Code inside the loop can only watch."** It can also steer. Each response message is yielded to your loop body ahead of the next request, and the body may modify the runner's state. Afterward the runner looks at whether the message history changed. If it did, the runner forgoes its usual step of appending the assistant message and tool results, and it uses your state without adjusting it.

**"Setting parameters works the same way in every SDK."** Python and TypeScript differ. In Python, `runner.set_messages_params(lambda params: {**params, "max_tokens": 2048})` changes the budget while the automatic append continues as usual. In TypeScript, `setMessagesParams()` counts as modifying state, and the current iteration's assistant message and tool result are dropped.

**"No tool ever runs before the turn has stopped."** That is untrue when `run_tools_eagerly` (Python) or `runToolsEagerly` (TypeScript) is on. A complete tool call can then execute early, even in a turn that goes on to end with `schema_enforcement_failed`, the stop reason with which models later than Claude 5.5 can flag a response that doesn't match your schema. Keep the option off for any tool that has side effects, such as one that sends a message or writes a record.

**"Message threads are something I have to opt into."** Where message threads are available, the runner already uses one by default, and you can choose to run without it. This affects error handling: in the rare case of a schema mismatch, some streams in a thread end with an API error.